A travel-planning assistant lets Claude look things up online only when a message mentions dates or prices. The developer adds the search capability for those turns and removes it for the rest, then notices that the long system prompt keeps being reprocessed.

The switching is the cause. On the Claude API, enabling or disabling the web search tool between requests invalidates the system and messages prompt caches. Prompt caching reuses an already processed request prefix, ordered `tools` → `system` → `messages`, and a change at one level invalidates that level and everything after it.

Keeping web search in the same state, on or off, for the whole conversation avoids this invalidation. On models with preserved thinking there is a second reason: adding the web search tool invalidates later thinking blocks, and a request that sends those blocks back can get a 400 error.